**Baseline token cost of declaring Claude's browser toolset**

*Before Claude opens a single page, how much input does adding the browser tool cost me? And does the model matter?*

Budget roughly 6,600 input tokens for a request that declares `browser_toolset_20260801` with its default members, the individual tools such as `navigate` and `screenshot` that the toolset provides. The model shifts the figure slightly: about 6,670 tokens on Claude Sonnet 5, and about 6,610 on the other models that support the browser use tool. This overhead pays for two things, the member tool definitions and the tool use system prompt. Browser use otherwise follows standard tool use pricing. The `tools` entry that adds the overhead has a type and no `name`:

```json
{"type": "browser_toolset_20260801"}
```